Seeing **In review** on the application's page in Anthropic's Verification Portal means that an Enterprise Frontier Safeguards (EFS, in beta) application started from a vendor's link has been submitted. Anthropic's review can take several weeks. A different result is possible at that moment: a message saying that the organization isn't eligible yet. When that message shows up in place of **In review**, the portal didn't send the application, and no decision will follow.